A technical writer keeps her skills on claude.ai and has them synced into Claude Code. Scrolling the command menu, she used to see each one listed as `anthropic-skills:<name>`, and she wonders why they now look shorter after an update, and whether that always holds.

Claude Code 2.1.281 made that change. Skills synced from claude.ai are now shown by their short name rather than as `anthropic-skills:<name>`. It applies in four places: the `/` menu, `/skills`, `/context` and the `/plugin` Installed list. There is one condition. The short name is used only when no other command uses it, so the shorter form appears for those of her skills whose names don't collide with another command.